**`aws` isn't on PATH on our machines. Fix for Claude Desktop?**

Set `inferenceBedrockAwsCliPath` to the absolute path of the `aws` executable. In Claude Desktop on 3P (third-party inference), this string key is labeled **AWS CLI path** and has been available since version 1.13576.0. When you leave it unset, the executable is found on PATH, so machines where `aws` is already on PATH can skip it.

For the Bedrock Mantle provider there is nothing to fix. Mantle ignores `inferenceBedrockAwsCliPath`, and it needs no AWS CLI on the device because it authenticates with a bearer token.